A nightly job at a logistics company writes a shipping report to disk as a PDF. The developer wants to send that report to Claude from a Ruby script and get back a handle to use in a later request.

The Claude Files API fits: it accepts an upload and returns an object with an ID. In the Anthropic Ruby SDK (version 1.64.0 or later, no beta header), the script loads the `pathname` library, wraps the path in `Pathname`, and passes it inside an `Anthropic::FilePart` along with the content type:

```ruby
require "pathname"

file = client.files.upload(
  file: Anthropic::FilePart.new(Pathname("report.pdf"), content_type: "application/pdf")
)
```

`file.id` identifies the uploaded report, and it is the value that a message uses to point at the file. The `Pathname` wrapper matters, because a plain `String` would be uploaded as the file's contents.